A subtitling studio sets a Claude model per project in a config file: `claude-sonnet-5-6` for documentaries, `claude-fable-5-1` for dramas. Before relying on discounted retries after refusals, the developer wants to know whether those models are covered.

The discount is fallback credit, a Messages API beta (`fallback-credit-2026-07-01`) in which a refusal returns a token that lowers the caching cost of a retry on another model. Its supported models are:

- Fable: `claude-fable-5`, `claude-fable-5-1`, `claude-fable-5-2`
- Mythos: `claude-mythos-5-1`, `claude-mythos-5-2`
- Opus: `claude-opus-5`, `claude-opus-5-5`, `claude-opus-5-6`
- Sonnet: `claude-sonnet-5-5`, `claude-sonnet-5-6`

Both of the studio's models are among these ten. The retry still has to go to a permitted fallback model, within 5 minutes and with the beta on both requests, and some refusals return no token.